During code review at a freight brokerage, a reviewer flags a new Managed Agents project. The agent is meant to read carriers' published rate pages, yet the reviewer sees no line that grants it page access. She suspects the author forgot one.

Nothing is missing, provided the agent toolset has been added. Web fetch, the tool that retrieves full content from webpages and PDF documents, is part of the agent toolset in Managed Agents and is on by default once that toolset is in place. There is no separate activation step.

The reviewer's instinct comes from the Messages API, where a `web_fetch` tool must be added to the request's `tools`. In Managed Agents, the toolset's `web_fetch` entry is where domain lists (with no paths) and `max_content_tokens` are set. `max_uses`, `citations` and `cache_control` are not available there.